Choosing which tunnel's certificates to list in the Claude API is done in the URL, by placing the tunnel's ID, a string that starts with `tnl_`, between `/v1/tunnels/` and `/certificates`. That value is the `tunnel_id` path parameter of List Tunnel Certificates, and the endpoint has no other path parameter. Calls need `anthropic-beta: mcp-tunnels-2026-06-22`, since the Tunnels API is in research preview and can change with no deprecation period.